**First day on the Claude API. What exact text identifies Claude Sonnet 5 in a request? "Sonnet 5" with a space?**

Use the model ID `claude-sonnet-5`, all lowercase with hyphens. A model ID is the string that tells the platform which model should handle your request.

If your project later moves off the Claude API, that string carries over unchanged to four other platforms:

- Claude Platform on AWS
- Microsoft Foundry
- Claude Models on Google Cloud (Google managed)
- Claude Models on Google Cloud (Anthropic managed)

Amazon Bedrock is the exception, with prefixed IDs of its own: `anthropic.claude-sonnet-5`, or `global.anthropic.claude-sonnet-5` on bedrock-runtime. Since you are just starting out, note that Claude Sonnet 5 is a legacy model and Claude Sonnet 5.6 is the current Sonnet.